# Glossary: five Claude API latency terms and the wait each one addresses

**Hedged request.** A second attempt at a task, sent when the first attempt reaches a deadline. It fits the case where a few Claude API tasks run far slower than the rest because of variance. Every task that reaches the deadline costs a second attempt. If the slow tasks are slow because the work is long, limits and signals are the fitting lever instead, with their own price: a stop that fires costs an answer.

**Holding phrase.** Something a voice product says aloud while Claude has not yet produced visible output. It belongs with streaming, the thinking display and on-screen status lines. All four alter how long the wait feels more than how long it lasts, and a display setting can push the first text later.

**Keep-alive.** One of three prompt caching techniques for a first request that is slow after a quiet spell. The other two are pre-warming and a longer cache duration. Each is billed, and none of them helps when traffic is steady or the cached prefix is short.

**Message threads.** The lever for a long, growing conversation that is uploaded again on every call. Threads are added on top of prompt caching, which handles a different problem: a long prompt being read again on every call. Skip them or watch out with one-call tasks, with code that rewrites history, and with workloads that need context editing or compaction.

**Packing.** Placing several items in one request so that a job finishes sooner. The model then reads different input than it did with one item per request, so a packed version has to pass the project's eval before it counts as a win.